Halfway through a test on a spare laptop, Mei-Ling, a systems administrator at a publishing house, reaches an instruction to adjust a setting that governs reviews on the provider's side. She isn't sure whether leaving it alone will invalidate her results.

She is running **Test Auto mode checks on one device**, the procedure that confirms whether the model provider reviews Claude's actions in Auto mode. Her deployment is Claude Desktop on 3P with `inferenceProvider` set to `anthropic`, so inference goes directly to Anthropic's Claude API. With this provider, the **Server-side Auto mode checks** setting has no effect. Mei-Ling skips every instruction about that setting, starts at the step **Start a Code session in Auto mode**, and judges the outcome from the diagnostic report: a `verdict` line and no `no_verdict` line means the test passed. She repeats this for each model her editors can select.